Passing `expiresInSeconds` to `$client->files->upload()` makes a Claude Files API file temporary from the moment it is uploaded. The call below uses the Anthropic PHP SDK 0.43.0 or later, where `$client->files` needs no beta header, and `$client` is the SDK client:

```php
use Anthropic\Core\FileParam;

$temporary = $client->files->upload(
    file: FileParam::fromString($content, 'report.txt', contentType: 'text/plain'),
    expiresInSeconds: 86400,
);
```

Two consequences follow. After the expiry passes, any message that references the file fails. The setting also carries no guarantee that the data gets deleted, so it should not be treated as a deletion control.